Every night, a language school's grading tool sends the day's student essays to Claude Opus 5 for feedback, one request after another. Teachers read the comments the next morning. The founder asks what a month costs and whether the bill can shrink without changing models.

Claude Opus 5's base price is $5 per million input tokens and $25 per million output tokens. For a month with 20 million input tokens and 4 million output tokens, that is $100 plus $100, or $200.

Since no one is waiting on a live reply, the work is a candidate for the Batch API. Batch requests get a 50% discount on both input and output, which on Claude Opus 5 works out to $2.50 and $12.50 per million tokens. The same month would cost $100.